**Q: I wrote `client.organization().users().create(...)` with the Anthropic Rust SDK, figuring every resource has the usual create, read, update and delete set. Did I get the name wrong?**

That method doesn't exist: `client.organization().users()` has no `create`. The Anthropic Rust SDK gives organization users four methods, and the one that sends `DELETE` is named `remove`:

- `retrieve(UserRetrieveParams)` sends `GET /v1/organizations/users/{user_id}` and returns `OrganizationUser`.
- `update(UserUpdateParams)` sends `POST /v1/organizations/users/{user_id}` and returns `OrganizationUser`.
- `list(UserListParams)` sends `GET /v1/organizations/users` and returns `Page<OrganizationUser>`.
- `remove(UserRemoveParams)` sends `DELETE /v1/organizations/users/{user_id}` and returns `UserRemoveResponse`.

You receive each of those types by awaiting the call.